**We fetch skill bundles with our own script rather than the prebuilt worker, and the agent can't run the executables inside. Why would that differ?**

Setting permissions became your job once you took over the download. With self-hosted sandboxes in Claude Managed Agents (beta), a skill may contain executables that the agent runs directly. The `ant` CLI worker and the SDK workers extract each skill bundle with the executable permissions recorded in it left intact. When you download skills yourself, you have to set those executable permissions yourself.

As for location, the prebuilt workers put each skill under `<workdir>/skills/<name>/`, where `<workdir>` is the worker's working directory and `<name>` is the skill's name. With a working directory of `/workspace`, that is `/workspace/skills/<name>/`.